# Lab exercise: match each Claude web search query to its results (Python)

**Task.** Given the parsed JSON body of a Claude Messages API response that used the web search tool, print every query with its outcome.

**Background.** A search appears as two blocks. The `server_tool_use` block has `"name": "web_search"`, the query under `input`, and an `id` such as `srvtoolu_01WYG3ziw53XMcoyKL4XcZmE`. The `web_search_tool_result` block repeats that value in `tool_use_id`.

**Solution.**

```python
def list_searches(body: dict) -> None:
    queries = {
        b["id"]: b["input"]["query"]
        for b in body["content"]
        if b["type"] == "server_tool_use" and b["name"] == "web_search"
    }
    for b in body["content"]:
        if b["type"] != "web_search_tool_result":
            continue
        print(queries.get(b["tool_use_id"]), "| caller:", b.get("caller"))
        found = b["content"]
        if isinstance(found, dict):
            print("  failed:", found["error_code"])
        elif not found:
            print("  no matches")
        else:
            for r in found:
                print(" ", r["title"], r["url"], r.get("page_age"))
    print("searches:", body["usage"]["server_tool_use"]["web_search_requests"])
```

**Why three branches.** `content` is a single `web_search_tool_result_error` object on failure, an empty list when the search succeeded without matches, and otherwise a list of `web_search_result` blocks.

**What is printed per result.** `title` and `url` identify the source page, and `page_age` tells when the site was last updated. The function skips `encrypted_content`, which the API decrypts in later requests to restore the results in Claude's context.

**The `caller` column.** With dynamic filtering, Claude writes and runs code that filters results before they reach the context window. It requires `web_search_20260209` or later and a Claude 4.6 or later model or Claude Mythos Preview. Searches made that way carry `caller` on both blocks, identifying the code execution call that made them, and the code execution tool's result blocks also appear in the response.